A developer building a chat-ops bot for a tram operator wants one formatter that posts the permitted Claude networks after a lookup and after a change. She expected to write two parsers.

One is enough. In the Claude Admin API's beta IP allowlist feature, `GET` and `POST` on `/v1/organizations/ip_allowlist` return the same shape: `type`, `ip_ranges`, `ip_ranges_version` (which identifies this list) and `enforcement` (the state of the allowlist).

```json
{
  "type": "ip_allowlist",
  "ip_ranges": ["198.51.100.0/24", "203.0.113.0/24"],
  "ip_ranges_version": "09b7842f4c2732d8848f1d4c2fa72b037903aaa8568c48d3db55a3c7bed395a8",
  "enforcement": {
    "type": "enabled",
    "admin_access": { "type": "any_address" }
  }
}
```

This example shows an allowlist that is on. When it is off, `enforcement` is just `{ "type": "disabled" }`, so the formatter should look at `enforcement.type` before reaching for `admin_access`.